**PENDING and active rollup rules in TRES Finance compared**

A TRES Finance rollup rule merges repetitive sub-transactions into one daily or monthly entry. Newly created rules start in PENDING status and activate on the next processing cycle. According to the tres-rollup-rules skill in the TRES Finance plugin for Claude Code, that status decides what can still be changed through the TRES Finance MCP connector.

| Action | PENDING rule | Active rule |
|---|---|---|
| Edit | Possible via `ruleId` | Not available; the rule must be recreated |
| Delete through the API | Allowed | Not allowed; TRES support handles it |

A pending rule therefore has two routes to correction. It can be deleted and recreated, or it can be edited by adding the optional top-level field `ruleId` to a creation request. Such a request has three required fields, `name`, `interval` and `rule`. Besides `ruleId`, it accepts the optional `startDate` and `endDate`, and the skill sets `createdBy` to `AI`.

In-place edits carry a warning. Pending rules may be auto-approved after a delay, so an edit can race with activation. The skill tells Claude to prefer creating new rules and to edit a pending one only when the user explicitly asks.

The switch between states is outside the caller's hands. The backend processing pipeline manages activating and deactivating rules, and the API offers no direct control over either.